**`on("session.start") is registered twice without a matcher`**

This error appears when a Claude Code mod calls `on` two times for the `session.start` event and supplies no matcher, the optional filter object in the second argument. The module fails to load. The rule behind it is that each event is registered once per matcher. To fix it, merge everything the mod does at session start into a single hook, as in this JavaScript:

```javascript
on('session.start', async ($, e, next) => {
  // all session start work goes here
  return next(e)
})
```